**Thinking silently disappears from a request in the middle of tool use**

An agent on the Claude API sends a request while tool calls and results are still being exchanged, the request succeeds, and the response has no thinking block. One possible reason is that the application altered its thinking configuration at that point. The API is allowed to drop thinking for such a request, and it raises no error to flag it. Wait for the turn to finish and make the change before the next turn: between turns is the place to adjust the `thinking` setting.